"How much is the game team actually using Claude Code, and what does it cost us?" The head of a mobile game studio asks this at every planning meeting, and an engineer answers by polling colleagues in chat and guessing at totals.

The Claude Code Analytics API replaces the polling. Anthropic launched it on September 10, 2025, to give organizations programmatic access to usage metrics for Claude Code. The metrics included three kinds of information: productivity metrics, tool usage statistics, and cost data. The engineer can write a job that pulls these figures into the studio's planning report.

The granularity shapes the design. The API's metrics were aggregated by day, so a job that runs once a day and charts trends across weeks suits the data better than a display meant to change minute by minute.